**Q: Claude Code was reconnecting Remote Control and printed the line below. What actually failed?**

```text
Remote Control disconnected — OAuth token refresh failed — run /login to re-authenticate
```

While Claude Code was reconnecting, claude.ai rejected the login token saved on your machine, and the attempt to refresh that token didn't yield a new one. The same `OAuth token refresh failed` text also appears when the login service gives no answer until the connection's current credential expires. Either way, Remote Control has stopped while your local session continues. Run `/login` to sign in again, then `/remote-control` to reconnect the session.